`%pip install "anthropic<1" python-dotenv` is the install command that the Claude Academy course "Building with the Claude API" runs in a Jupyter notebook before any API calls are made. It adds two Python packages. The first is `anthropic`, Anthropic's Python SDK, and the `<1` constraint pins it to a version below 1. The second is `python-dotenv`, which the course uses to load the API key from a `.env` file.

```bash
%pip install "anthropic<1" python-dotenv
```